A support team supervisor at an online retailer notices that every agent has added different extras to Claude, which makes training new hires inconsistent. She asks the administrator what can be decided centrally in Claude Desktop on 3P (third-party).

Skills and plugins are managed with five keys in the Capabilities category. For skills there are `disableBundledSkills` (Disable bundled skills and workflows) and `skillCreationEnabled` (Allow user-created skills). For plugins there are `userPluginMarketplacesEnabled` (Allow user-added plugin marketplaces) and `userPluginUploadsEnabled` (Allow user-added plugins). `skillScanningEnabled` (Skill and plugin security scanning) names both. The three keys about user-created or user-added items address her problem most directly. The administrator can set them in an MDM profile or the local configuration file, or return them from a bootstrap server, unless a key is labeled otherwise. All five also work with Admin Console deployments.